An administrator named Ingrid exports Claude Code telemetry to a collector whose credentials expire regularly. She set up a script to supply fresh ones, yet only the fixed token ever gets sent. Her environment contains `OTEL_EXPORTER_OTLP_PROTOCOL=grpc`.

The protocol is the cause. Claude Code supports dynamic headers, where a script configured as `otelHeadersHelper` generates the OpenTelemetry headers for enterprise environments that need dynamic authentication. They apply only to the `http/protobuf` and `http/json` protocols. Under `grpc`, Claude Code uses nothing but the static headers variables: `OTEL_EXPORTER_OTLP_HEADERS` and its per-signal variants.

Ingrid has two options. She can stay on `grpc` with a static header, or switch protocols so that the script takes effect:

```bash
export OTEL_EXPORTER_OTLP_PROTOCOL=http/protobuf
```

Terminal sessions that get their OTLP endpoint from the Enterprise Admin Console don't follow the protocol variable.